**Someone mentioned a retention rule for Claude Opus 5.6 on Google Cloud. What is it, and does it apply to other models?**

It applies to a group called Covered Models, and Claude Opus 5.6 is one of them. On Claude Models on Google Cloud (Google managed), a Covered Model requires data to be retained for 30 days. The exception is customers who qualify to use the model with zero data retention, and your account team can tell you whether you do.

How you satisfy the rule depends on the model. With Claude Opus 5.6, you turn on data sharing, a setting that gives Anthropic access to your prompts to that model and its responses. For any other Covered Model, open that model's page from Google Cloud's "Anthropic's Claude on Google Cloud models" listing and follow its steps to enable it.